**Checklist: before you chart October against December in Claude Enterprise Analytics**

A trend line that crosses November 20, 2026 mixes two session definitions for chats in Chat and Cowork unified. Work through these checks before publishing a chart built on the Claude Enterprise Analytics API.

1. **State both definitions.** Formerly, moving into a Cowork cloud session (a sandbox where Claude runs code) made a chat a session, on later days too, and some file uploads could cause that move. Under the new rule, a session ran from Claude's first successful Bash command, file creation, or file edit on a UTC day to the end of that day.
2. **Mark a transition period, not a cutover.** The rule spread gradually, existing chats could change after new ones, and the API did not show which rule a chat followed.
3. **Leave the history as it is.** Activity from before a chat switched was not recounted.
4. **Do not infer sessions from skill or plugin use.** List User Activity put that use in the `sessions` object of `chat_cowork_unified_metrics`, even on days with no session.
5. **Footnote `distinct_skills_used_count`.** In switched chats, the API lacked names for some skills that Anthropic did not make, so the sum over `chat` and `sessions` could fall.
6. **Footnote connector counts.** In most chats, `connectors_used_count` and `distinct_connectors_used_count` followed messages: `chat` before the session started, `sessions` after. Each total could rise or fall.
7. **Check Get Connector Usage pull dates.** `individual_auth_distinct_user_count` and `managed_auth_distinct_user_count` could omit some users of switched chats. A fix reported on November 23, 2026 restored most of those users for most organizations, for data from November 19, 2026 (UTC) onward.
8. **Allow for other drift.** Other counts from the connector, skill, and plugin usage endpoints could be higher or lower.